**Reading a Bedrock agent session's events from a terminal**

A developer with AWS credentials and a session ID can follow a Claude Managed Agents session on Amazon Bedrock using one shell command:

```bash
curl https://bedrock.$AWS_REGION.amazonaws.com/anthropic/v1/sessions/$SESSION_ID/events/stream \
    -H 'anthropic-version: 2026-10-21' \
    -H 'anthropic-beta: managed-agents-2026-04-01' \
    --aws-sigv4 "aws:amz:$AWS_REGION:bedrock" \
    --user "$AWS_ACCESS_KEY_ID:$AWS_SECRET_ACCESS_KEY" \
    -H "x-amz-security-token: $AWS_SESSION_TOKEN"
```

The first line picks the region and session. The next two set the API version and the Managed Agents beta. The last three handle AWS authentication: SigV4 (AWS Signature Version 4) signing for the `bedrock` service, the key pair, and the session token. The operation being called is Stream Events, which is in beta.